**`stop_reason` handling in the orchestration-mode agent loop**

`stop_reason` decides what `ModeAgent.turn`, the main agent loop of the Claude API orchestration-mode example (Anthropic Python SDK, `claude-opus-5-6`), does after each call. The response content is first appended as an assistant message. A value of `pause_turn` makes the loop call the API again. If the value is neither `tool_use` nor `max_tokens`, or the response holds no `tool_use` blocks, the loop joins the text blocks and returns them.

```python
self.messages.append({"role": "assistant", "content": response.content})

if response.stop_reason == "pause_turn":
    continue
calls = any(block.type == "tool_use" for block in response.content)
if response.stop_reason not in ("tool_use", "max_tokens") or not calls:
    text = "".join(
        block.text for block in response.content if block.type == "text"
    )
    return text
```